With a tool runner on an Anthropic Python SDK message thread (beta), changing parameters through `set_messages_params()` may fail to override what a stopped call left behind. The carried-over arguments, which exist when `resumption` is enabled and a reply stopped early, are not replaced in two cases: a value edited in place, and a value that is the thread's own. The method meant for replacing them is `thread.update()`.